# How to add extension support to an MCP client

Official Model Context Protocol (MCP) extensions, such as MCP Apps, Tasks or Events, are always opt-in. An extension is used only when both the client and the server declare support for it. A developer building an MCP client adds an extension in four steps.

**1. Review the specification.** Start by reading the extension's specification in the repository that holds it. Two examples are `ext-auth` (github.com/modelcontextprotocol/ext-auth) and `ext-apps` (github.com/modelcontextprotocol/ext-apps).

**2. Declare your support and read the server's.** This step runs in two directions. Outbound, your client states its support in the `extensions` field of `io.modelcontextprotocol/clientCapabilities`, which it sends in the `_meta` of each request. The names nest like this:

```
_meta
  io.modelcontextprotocol/clientCapabilities
    extensions
```

Inbound, your client reads the server's `extensions` from the server's `server/discover` response. That response tells you which extensions the server supports, and therefore which ones the two sides have in common.

**3. Implement the protocol requirements.** Build the behavior that the specification from step 1 requires of a client.

**4. Update the Extension Support Matrix.** The MCP Extension Support Matrix is the community-maintained table of which clients implement which official extensions. Submit a pull request that updates it, so your client's new support is recorded there. Pull requests for the matrix go to github.com/modelcontextprotocol/modelcontextprotocol.

Each official extension has an identifier. MCP Apps, for instance, is `io.modelcontextprotocol/ui`, Tasks is `io.modelcontextprotocol/tasks`, and Skills over MCP is `io.modelcontextprotocol/skills`.